An engineer moving a hotel-booking chatbot from an API key to Idira Secure Workload Access (SWA) identities runs a test message, and Claude answers. She wants proof that the new identity was used.

A reply is only half of the check. A Workload Identity Federation setup based on a spiffe-helper token file works when two things hold: Claude replies, and the Claude Console records a successful exchange of the JWT-SVID (SWA's short-lived identity JWT) for an Anthropic access token. Exchanges are listed on the **Authentication events** tab of the Workload identity page, at `platform.claude.com/keys/workload-identity?tab=history`.

If Claude replies but the tab shows no exchange, the Anthropic SDK used a different credential. Unset `ANTHROPIC_API_KEY` and `ANTHROPIC_AUTH_TOKEN`, then run the test again. If the call instead fails with a `401` `authentication_error`, the same tab gives the reason.